A pub quiz generator prints the supporting quote under each answer on the host's card. The developer has two questions: how much space the quote needs, and whether all those quotes and links inflate the token count.

The quotes come from citations that Claude's web search tool attaches on the Messages API. Each `web_search_result_location` has a `cited_text` field with up to 150 characters of the cited content, which gives the card layout a firm ceiling. The fields `cited_text`, `title` and `url` are counted toward neither input nor output token usage.

The fourth field, `encrypted_index`, is a reference that must be passed back in multi-turn conversations. If the host asks for a harder question on the same topic, the generator resends the earlier assistant blocks as received, with that field intact. These details concern the Messages API; web search in Claude Managed Agents comes without `citations`.